A cloud engineer at a travel booking company sends a request about one of his organization's outside keys to the Claude API. It is turned down, and he wants to know whether the key itself is the problem. The response has HTTP status 400 and this code:

```
error_code: "external_key_validation_failed"
```

In the Claude API External Keys endpoints, `external_key_validation_failed` means that the External Key failed Anthropic's validation, so the request was refused. The error message gives the reason, if there is one, so he reads the message first, knowing that it may not contain a reason. This code differs from `external_key_validation_timed_out`, also status 400, where Anthropic's validation did not finish in time.